**I've only hooked up my accounting software so far. I assume the Monday brief won't work until everything else is connected? And how would I check the numbers it gives me?**

It works with one tool. The `/monday-brief` skill in the Claude for Small Business plugin has Claude write one section per connected tool, so with only accounting connected you get a single section. Each tool you add later, such as a payment processor, CRM or calendar, fills in another section of the brief.

For checking, the skill notes which tools it read from. When a figure looks off, you can go to the tool it came from and verify it there.